**Three mistaken assumptions about Claude's preserved thinking**

On the Claude API, a replayed `thinking` block is checked against its `signature`, which records the producing model and the conversation so far. The *prefix check* fails when earlier content differs from that record. Developers building agent harnesses can guess wrong about what counts as a difference.

**"A tool description is only documentation, so I can polish it."** Consider a tool whose description goes from the first string to the second halfway through a Claude Fable 5.1 conversation:

```
"description": "Look up an order."
"description": "Look up an order by its ID."
```

The check treats name, description and `input_schema` together as the tool's definition. That single rewording invalidates each thinking block produced before it. An append-only route exists under the `inline-tools-2026-09-15` beta: append a `tool_addition` containing the new definition and leave the original tool list untouched.

**"Upgrading the model gives a clean slate."** Being able to read a block does not exempt it from the check. Claude Opus 5.5 reads Claude Sonnet 5.5's blocks, and it applies the prefix check to them as well. If the harness edited the history before moving the conversation up, that edit is still a break afterward.

**"A reply from a non-Claude model poisons the thread."** It does not, when handled as a plain append. Add the reply at the end of the history as an assistant message made of `text` and `tool_use` content, include no `thinking` blocks in it, and alter nothing before it. Earlier thinking survives, and reasoning that Claude Fable 5.1 produces after that reply is valid too.